**Q: Before generating the HTML report in `/claude-api hillclimb`, do I need an export step to get my results into some report format? I'd rather not maintain another pipeline.**

No export step is needed. The report builder, either the full `build-report.mjs` or the lite `build-report-lite.mjs`, reads the files each hill-climbing round already writes: `summary.json`, `results.jsonl`, the `traces/` directory and the `change.*` files that record what was altered. If a round has been recorded in the normal layout under `.claude/hillclimb/<flow>/`, the builder has all of its inputs and nothing extra has to be produced. Wait for the round's eval runner to exit, then run the builder on the flow directory.